**The mic in Claude Code for VS Code keeps failing with a speech service error. Where do I even look?**

*I talk to Claude Code more than I type, and today I got "Dictation error: The connection to the speech service was lost". No clue what broke.*

Check the logs. Open the VS Code Command Palette, run **Claude Code: Show Logs**, and search the output for `Speech-to-text`.

That step applies to all three of these dictation messages in VS Code:

- `Dictation error: The speech service refused the connection`
- `Dictation error: The connection to the speech service was lost`
- `Dictation error: Couldn't connect to the speech service`

So whether the service refused you, dropped you, or was never reached, you start diagnosing with the same command and the same search term.